A textile mill wants an agent to test new weave patterns. The pattern compiler is an in-house program installed on the mill's own machines, next to a large archive of past designs.

Claude Managed Agents runs an agent's tools in an environment of one of two kinds. With `cloud`, Anthropic provisions a sandboxed container for each session. With `self_hosted`, the tools execute on the developer's own worker while Anthropic still runs the agent loop.

Three signals point to `self_hosted`: the tools must run on the developer's own infrastructure, secrets can't leave that infrastructure, or the job depends on binaries or data that the cloud container won't have. The mill's compiler and archive match the third, so `self_hosted` fits. Without any of these signals, `cloud` is the choice. On Claude Platform on AWS, a self-hosted worker authenticates with IAM instead of an environment key.